**The `args` parameter of a saved workflow**

`args` is the parameter through which a saved Claude Code dynamic workflow, a JavaScript script that orchestrates subagents, accepts input. The script reads it as a global named `args`, which is `undefined` if omitted. It can carry a research question, a list of target paths, or a configuration object at invocation time, so the script needs no edit per run.

```text
/triage-issues [1024, 1025, 1030]
```

Here the saved workflow receives a JSON array of issue numbers, and the script can call array methods on `args`.